Halfway through a chat in a homebrewing app, a user attaches notes on a favorite stout. The backend packages them as a folder of instructions, uploads it for Claude, and assumes that it belongs to that one chat.

That folder is a custom Agent Skill, and on Claude Platform an upload is not tied to an end user, a conversation or a session. It belongs to the workspace. Any API key with access to that workspace can read the Skill, use it in a request, and delete it, including the key of the app's unrelated shop backend if that key reaches the same workspace.

When certain Skills must stay separate, upload them to a workspace of their own, and access that workspace only with API keys scoped to it.